Hitting the spend cap pauses a session's work in Claude Managed Agents (beta `managed-agents-2026-04-01`), and the work can carry on within the same session. To continue, POST a fresh cap to `/v1/sessions/$SESSION_ID`, where `$SESSION_ID` is that session's ID. Pick an amount above the list cost the session has used up, written in cents as an integer string; `"4000"` stands for $40.00.

```json
{ "budget": { "type": "limit", "max_list_cost": { "amount": "4000", "currency": "USD" } } }
```

Work picks up again once the API accepts the update. This pause is named `budget_reached`.